The takedown skill in the ip-legal plugin of anthropics/claude-for-legal lists six §512(c)(3)(A) elements and says every one must be present in a DMCA takedown notice:

1. A physical or electronic signature of the rights holder or authorized agent.
2. Identification of the copyrighted work: title, description and registration number, if any.
3. Identification of the infringing material, with location information.
4. Contact information: address, phone and email of the complaining party or agent.
5. A good-faith belief statement.
6. An accuracy and authority statement under penalty of perjury.